Chat and Cowork unified, the new unified Claude experience on Enterprise plans, runs longer tasks in an isolated cloud environment. Every conversation that needs one receives a virtual machine of its own, managed by Anthropic. Once the virtual machine has been idle for a few minutes, it is stopped and its disk is saved as an encrypted snapshot. The sandbox environment expires 30 days after it was created.